**Q: Drafting options for an `AskUserQuestion` call: three budget tiers plus "Other, please specify". Good?**

Drop the last one. The `AskUserQuestion` tool appends a free-text option automatically, so a hand-written "Other" only duplicates it. A user whose budget matches none of your tiers can already type a different figure.

Your three tiers are enough: the claude-api skill's `latency-optimize` workflow gives each question two to four concrete options. List the tier you recommend first and label it "(Recommended)", or "(Default)" if it is one of the workflow's restrictions questions. Where the tool is unavailable, as in headless runs, ask one short question at a time instead.